Programmatic tool calling, in which Claude calls tools from code in a code execution container, has been measured on agentic search benchmarks such as BrowseComp and DeepSearchQA. These benchmarks test multistep web research and complex information retrieval. Adding the feature on top of basic search tools raised performance by an average of 11 percent, and it did so with 24 percent fewer input tokens.